Keeping Claude Desktop on Claude for Government involves a different profile key depending on the app version. Releases older than 4.16336.0 read `disableDeploymentModeChooser`. Starting with 4.16336.0, the app requires `deploymentMode` set to `3p`. An administrator therefore puts both in the fleet profile, as in this macOS example:

```xml
<key>disableDeploymentModeChooser</key>
<string>true</string>
<key>deploymentMode</key>
<string>3p</string>
```

The exception is a Linux device still on an older release, whose settings file must not contain `deploymentMode` yet, as the unknown key counts as an error.